The meaning of `503` on a Claude Tag Bundle's lists depends on which list the request targeted. In the Claude Tag API, a beta for Claude Enterprise organizations only, the two cases are:

- **Repositories:** GitHub failed or refused Claude's requests, or Anthropic couldn't complete a check. Part or all of the change might have been stored.
- **Plugins:** Anthropic couldn't read the list or couldn't complete a check. The change might have been stored.

Neither response proves that the Bundle is unchanged, so read the list again before deciding to retry.